**Listing every file of my Skill by hand is tedious. Is there a way to push the entire folder to Claude Platform?**

Three tools upload a whole directory as a custom Agent Skill: `files_from_dir()` in the Python SDK, `Upload::from_dir()` in the Rust SDK, and the `ant apply` command in the CLI. The directory is your Skill bundle, with `SKILL.md` at its top. Here the Python helper supplies the files for a new version of an existing Skill:

```python
import anthropic
from anthropic.lib import files_from_dir

client = anthropic.Anthropic()

new_version = client.skills.versions.create(
    skill_id="skill_01AbCdEfGhIjKlMnOpQrStUv",
    files=files_from_dir("financial_skill"),
)
```

Uploading a zip archive or individual file objects remains an option too.